`tool_result` blocks are not something a developer sends for the Claude API's code execution tool. The API runs each command server-side and hands the output to Claude inside the same request. One exception affects timing. When Claude calls one of the application's client tools alongside code execution, the response contains the code execution call without its result. The developer sends back `tool_result` blocks for the client tools, and the code execution result arrives in a later response.